**Annotated listing: the three nesting levels of an OAuth credential in Claude Managed Agents (Ruby SDK)**

When an agent in Claude Managed Agents declares an MCP server, the declaration contains no authentication. The credential is placed in a vault instead. This beta Ruby call stores an OAuth credential for Slack's MCP server, with its levels marked:

```ruby
credential = client.beta.vaults.credentials.create(
  vault.id,
  display_name: "Alice's Slack",
  auth: {                                        # level 1
    type: "mcp_oauth",
    mcp_server_url: "https://mcp.slack.com/mcp",
    access_token: "xoxp-...",
    expires_at: "2026-04-15T00:00:00Z",
    refresh: {                                   # level 2
      token_endpoint: "https://slack.com/api/oauth.v2.access",
      client_id: "1234567890.0987654321",
      scope: "channels:read chat:write",
      refresh_token: "xoxe-1-...",
      token_endpoint_auth: {                     # level 3
        type: "client_secret_post",
        client_secret: "abc123..."
      }
    }
  }
)
```

**Outside the hashes.** The vault's ID opens the argument list, and `display_name:` labels the credential.

**Level 1, `auth`.** The type `"mcp_oauth"` marks an OAuth credential for an MCP server. `mcp_server_url` says which server the credential serves. `access_token` is the token itself, and `expires_at` is the timestamp at which that token expires.

**Level 2, `refresh`.** The settings for refreshing the token are grouped in this hash inside `auth`. The Slack case supplies the token endpoint, the client ID, the scope string `"channels:read chat:write"` and the refresh token.

**Level 3, `token_endpoint_auth`.** The OAuth client secret sits deepest, inside `refresh`, paired with `type: "client_secret_post"`. The client ID and the client secret are therefore on different levels.

Two different URLs appear in the listing. `mcp_server_url` on level 1 points at the MCP server, while `token_endpoint` on level 2 points at Slack's OAuth token address. Two `type` keys appear as well, one for the credential and one for the token endpoint authentication.